A site reliability engineer restarts an agent's container and pulls the latest code, expecting a clean slate. The new session nevertheless finds the previous one's "finished" marker waiting for it. He wants to understand what was carried over and how.

In the archived anthropics/riv2025-long-horizon-coding-agent-demo repository, `claude_code.py` signals normal completion by writing `desired_state: "pause"` to `generated-app/agent_state.json`. That file sits on EFS, the storage behind `/app/workspace/agent-runtime`.

LEARNINGS.md gives two reasons why the file outlives its session. First, EFS persists across container restarts, so restarting does not erase it. Second, `git pull` does not remove untracked files, so updating the cloned repo leaves it in place. The next session's subprocess therefore starts with a stale "pause" state that the earlier, completed run wrote.